**Can I mention a deprecated Zoom API in a skill, or is that banned outright? What else is off limits?**

It is not banned outright. The "Don't" list in the contributing guide for the partner-built Zoom plugin (anthropics/knowledge-work-plugins) says not to "Include outdated or deprecated APIs without noting it," so the rule is against including such an API with no note about its status. Four other items complete the list. Contributors should not include unverified information, speculate about undocumented behavior, copy proprietary code without permission or over-engineer examples. The item on proprietary code also carries a condition, since it concerns copying done without permission.